Cluster operations, infrastructure provisioning and CI/CD automation each get a custom MCP server of their own in the advanced plugin example of the plugin-structure skill, in Anthropic's claude-plugins-official repository. Clusters go to a Kubernetes server, provisioning goes to a Terraform server, and CI/CD goes to a GitHub Actions server. All three are part of the made-up `enterprise-devops` Claude Code plugin.